**Worked example: a high interface score on PD-L1**

Suppose a Binder Gauntlet run (the miniprotein binder design skill in Anthropic's anthropics/life-sciences repository) returns a helical design against PD-L1 with a higher interface score than any control. A reviewer following the guide would reason in four steps.

*Step 1: check the controls.* Known binders and non-binders should have gone through the identical screen first, with their numbers next to the panel's in the dossier. If the screen failed to tell the target's known partner from a shuffled sequence, the high score carries little information.

*Step 2: compare with the back-tests.* The skill's `backtests.md` records a three-program screen on PD-L1. It kept all thirteen public negatives below 0.25 and found natural and engineered PD-1. It also missed the binding domains of three of the four marketed anti-PD-L1 antibodies tested, and it could not tell a micromolar partner from a picomolar one. The guide says to expect designed helical miniproteins to score above real binders on this screen because of how they are built, so the design's lead over the controls is unsurprising.

*Step 3: read the wording.* An interface score measures a predictor's confidence in a modelled interface. Developability numbers are descriptors shown against reference proteins, with no pass or fail where the literature gives no threshold. A good report does not call the design a binder or rank designs by "affinity", and the dossier ends by listing what was not assessed.

*Step 4: state the conclusion.* If the design survives the guide's hand checks, it becomes a candidate for expression and a binding assay. A qualified protein scientist decides whether it goes to the bench, and the assay is the first point at which anyone can say that it binds.